**How do I get access to workload authorization grants on the Claude API?**

Request it through the form at https://claude.com/form/workload-authorization-grants. When workload authorization grants launched in beta for Claude Managed Agents on the Claude API on December 8, 2026, using them required that access request.

The grants are part of agent identity. They let an agent call an MCP server protected by OAuth as itself, and you have no secret to store for that connection. For example, an agent that needs tools from an OAuth-protected issue-tracker MCP server can reach it under its own identity. Keep in mind that the feature launched as a beta when you decide which agents rely on it.